A freelance web developer copies the contents of his README and git workflow guide into the assistant's instruction file. Each time the originals change, the copies drift out of date.

Claude Code's CLAUDE.md, the persistent instruction file read at session start, can import other files, so copying is unnecessary. The syntax is `@path/to/import`. An imported file is expanded and loaded into context alongside the CLAUDE.md that references it. He can replace the pasted text with references:

```text
See @README.md for project overview and @package.json for available npm commands for this project.

# Additional Instructions
- git workflow @docs/git-instructions.md
```

These lines pull in the README, `package.json` and the workflow guide. Importing organizes the material but doesn't reduce its context cost, since all three files load with the CLAUDE.md.